**Annotated file: the body of a `SKILL.md` in an Agent Skill**

Every Agent Skill has a `SKILL.md` file. Below its YAML frontmatter comes the body, known as Level 2 or the instructions. This one belongs to a custom `pdf-processing` Skill:

````markdown
# PDF Processing

## Quick start

Use pdfplumber to extract text from PDFs:

```python
import pdfplumber

with pdfplumber.open("document.pdf") as pdf:
    text = pdf.pages[0].extract_text()
```

For advanced form filling, see [FORMS.md](FORMS.md).
````

**The purpose.** The body is where procedural knowledge goes: workflows, best practices and guidance for doing the work.

**The timing.** None of this text is in Claude's context window at startup. It arrives after a request matches the Skill's description and Claude reads the file from the filesystem with bash. At that point the Skill counts as triggered, and the body costs under 5k tokens.

**The snippet.** A short Python example using `pdfplumber` sits inline as quick-start guidance for extracting text.

**The last line.** An ordinary Markdown link sends Claude to a more specialized file for form filling. The target lives in the same directory:

* `pdf-processing/SKILL.md` has the main instructions.
* `pdf-processing/FORMS.md` is the form-filling guide.
* `pdf-processing/REFERENCE.md` is the detailed API reference.
* `pdf-processing/scripts/fill_form.py` is a utility script.

The three files beside `SKILL.md` are Level 3 content. They load as needed, and Claude accesses them only when they are referenced, which is the job the link performs for `FORMS.md`.